A request with `max_tokens=128000` should be streamed or batched on the Claude API, yet the calling code may only want the finished answer. The SDK covers this case by reading the stream on the caller's behalf. What comes back is a full `Message` object, no different from what a non-streaming request returns. In Python, the method to call is `stream.get_final_message()`:

```python
import anthropic

client = anthropic.Anthropic()

with client.messages.stream(
    model="claude-sonnet-5",
    max_tokens=128000,
    messages=[{"role": "user", "content": "Draft a long user manual."}],
) as stream:
    message = stream.get_final_message()
```